A trial participant's consent materials need to say why the research is being done, how long it lasts, which procedures it involves and that it is experimental. They also cover risks and discomforts, benefits, alternatives, confidentiality, any compensation that applies, the voluntary nature of participation, the right to withdraw and whom to contact. These twelve items are given as the key elements under 21 CFR 50.25 in Anthropic's clinical-trial-protocol skill, found in the anthropics/healthcare GitHub repository.